A data engineer at an insurance comparison site supplies the business intelligence team with regular extracts of marketing data from Eulerian. He needs to start some jobs now, set others to run later, and check how they are going.

The Eulerian Marketing Platform MCP lets him do this by talking to Claude. One of its feature areas is Eulerian's Data Warehouse, abbreviated EDW. The Claude marketplace listing describes the capability in one line: "Launch, schedule, and monitor EDW jobs and templated data exports." The three actions match his needs: launching for immediate work, scheduling for later runs, and monitoring for progress. They apply to both EDW jobs and templated data exports. Because the integration connects Claude directly to his Eulerian Technologies account, he can make each request in plain English.